**`ClaudeOrganizationSettingsUpdated` in the Compliance API**

`ClaudeOrganizationSettingsUpdated` is one of the activity objects returned by `GET /v1/compliance/activities`, the Compliance API endpoint that lists compliance activities. It carries an `updates` array. Entries for setting changes, such as the Claude Science, Artifact and skill sharing entries, have a `type` that names the setting, plus `current_value` and `previous_value`. Both value fields are optional and can be null. One entry looks like this:

```json
{
  "type": "artifact_publishing_enabled",
  "current_value": true,
  "previous_value": false
}
```